**Q: I came across "Atlassian MCP" in the Claude marketplace. What is it, and which Atlassian tools does it actually reach?**

Atlassian MCP is a plugin listed in the Claude marketplace. It connects Claude Code to your Atlassian Cloud products, and its listing names three of them: Jira, Confluence and Compass. Once the connection is in place, you work with those products from Claude Code through natural language commands, for example to search and create issues or to access documentation. The listing describes the purpose as integrating your development workflow with Atlassian's collaboration tools.